Owen maintains a shared development setup for a robotics lab. Before adding a guardrail plugin for Claude, he wants a list of the exact points in a session where it runs, so he can explain its footprint to the other engineers.

Hookify, from the Claude marketplace, includes four hooks. A hook here is a step that runs at a defined moment:

- `PreToolUse` runs before a tool call.
- `PostToolUse` runs after a tool call.
- `Stop` runs when Claude finishes responding.
- `UserPromptSubmit` runs when a prompt is submitted.

Two of the four surround tool calls, one on each side. The other two mark the turns of the conversation: the moment a prompt goes in and the moment Claude's response ends. Owen can give his colleagues those four names as the hooks that Hookify includes.